Viktor, a backend developer, wants his team's architecture rules already in place whenever Claude Code delegates planning work. He has been looking for a way to attach them to the Plan agent that comes with Claude Code and can't find one.

Claude Code's built-in agents, such as Explore and Plan, don't preload skills. Preloading means loading a skill at startup, and only custom subagents can do it, by listing skills in the `skills` field of their agent file. Viktor first makes sure his rules exist as a skill in `.claude/skills`. He then adds an agent markdown file in `.claude/agents`, writing it himself or asking Claude to create it, and includes a frontmatter line naming his skill:

```yaml
skills: architecture-rules
```

When he delegates to that custom subagent, the skill is loaded in full at the start.